`adata.uns["protein_names"].index(protein)` is the lookup that the scvi-tools skill's totalVI reference, in Anthropic's Bio-Research plugin, uses to find a surface protein's column in the denoised matrix `adata.obsm["protein_denoised"]`. That column colors a UMAP of the CITE-seq cells, with one subplot per protein. The example covers CD3, CD4, CD8, CD19 and CD14.

```python
import matplotlib.pyplot as plt

proteins_to_plot = ["CD3", "CD4", "CD8", "CD19", "CD14"]

fig, axes = plt.subplots(1, len(proteins_to_plot), figsize=(4*len(proteins_to_plot), 4))
for ax, protein in zip(axes, proteins_to_plot):
    idx = adata.uns["protein_names"].index(protein)
    sc.pl.umap(
        adata,
        color=adata.obsm["protein_denoised"][:, idx],
        ax=ax,
        title=protein,
        show=False
    )
plt.tight_layout()
```